A product manager at a sales software startup wants an automated note-taker to attend customer calls on Zoom. He asks his team which web request makes a program enter a meeting.

According to the REST API skill of the Zoom plugin, a partner-built Claude plugin in Anthropic's knowledge-work-plugins repository, the Zoom REST API does not "join" a meeting as a client. It can create a meeting and typically returns a `join_url`, a `start_url` and an `id`, but taking part in the meeting needs something else.

For an embedded or automated participant, the skill says builders typically look at two directions, depending on the end goal. One is the Meeting SDK, with its embed, join and start flows. The other is bot-style patterns: the Linux Meeting SDK, or RTMS for media access. Since the note-taker is an automated participant, the team begins by comparing those bot-style options.